`high` was the level in effect for anyone who used Claude Opus 4.8 (`claude-opus-4-8`) without choosing one, as of the May 28, 2026 launch. A Claude Code user and a developer calling the Messages API directly started from the same value, because the default covered every surface. The setting in question is the effort parameter.